**Q: Does a finished MCP task return its output in some special format? And where do errors show up?**

The output needs no special handling. With the MCP Tasks extension, once a task's status is `completed`, its `result` field holds exactly what the original request would have returned had it run synchronously. A `tools/call` that became a task, for instance, ends with the same result a direct `tools/call` would have given.

Errors go in a different field. If the status is `failed`, the task's `error` field contains the JSON-RPC error. You see either field in the `tasks/get` response, so check the status first, then read `result` or `error` accordingly.